When field positions on a non-fillable PDF come from two places, some from structure extraction and some from visual estimates on page images, they end up together in one fields.json file. The rule for that file is one coordinate system only: everything is converted to PDF coordinates and declared with `pdf_width`/`pdf_height`, rather than the `image_width`/`image_height` keys that signal image coordinates. Anthropic's pdf skill in the anthropics/skills repository states this as the final step of the Hybrid Approach in its FORMS.md guide.